**Troubleshooting: notices on a home screen widget made with Claude for Android**

These notices appear on widgets that Claude builds in a chat for an Android home screen, a beta feature on the Pro, Max, and Ultra plans. Some fixes use the widget's page, which opens when you tap the widget outside its buttons or tap it in Artifacts.

*The widget says "Couldn't update."* Tap the notice first. If it is still there afterward, go to the widget's page and look for "Fix with Claude" or "Ask Claude." Tap whichever one shows.

*The widget says "Couldn't load widget."* You have two options: tap it, or ask Claude to fix it. You can ask in the chat where you made the widget, or in the Tell Claude what to change box on the widget's page.

*The widget says "Update the Claude app" or "Update Android System WebView."* Open Google Play and update the app that the notice names. Widgets need the latest version of the Claude app on Android 12 or later, along with Android System WebView 140 or later.

*The widget says "This widget isn't available for this account."* Your plan doesn't include widgets. Check whether the widget has a scheduled task, which is a recurring run that Claude sets up for content such as a morning digest. If it does, delete the task under Scheduled. A scheduled task keeps running until it is deleted, and each run counts toward your usage limits.